# Adaptive thinking on Claude Haiku 5.5

Thinking is the reasoning a Claude model does before it answers, and the Claude API returns it in content blocks of type `thinking`. On Claude Haiku 5.5 the default mode is adaptive thinking: the model itself determines when to think and how much. No request setting is needed to switch it on.

Manual extended thinking, where the developer set `budget_tokens`, does not carry over from Claude Haiku 4.5. Claude Haiku 5.5 returns an error for it, so `budget_tokens` has to be replaced with adaptive thinking. The control that now trades response quality against speed and cost is the `effort` parameter. Thinking can also be switched off entirely, provided effort is `high` or below:

```
thinking: {"type": "disabled"}
```

Adjusting `effort` is the better of the two options.

The default has three consequences for client code.

First, the opening content block may not be the answer. A Claude Haiku 5.5 response can begin with one or several `thinking` blocks although the request never mentioned thinking, so blocks should be picked by their `type` field instead of by position.

Second, the thinking text is left out unless it is requested. Setting `thinking.display` to `"summarized"` returns summarized thinking.

Third, thinking consumes the output allowance. A `max_tokens` value written for Claude Haiku 4.5 is still accepted, but thinking tokens count toward it. When the limit is small, the response can end after a `thinking` block, with no text following it.